Before launching a wedding-planning assistant, a developer writes a preflight script that inspects only the model saved on the main agent. The script passes, yet session creation still fails with a 400 saying `does not support async tools`.

The script looks at too little. In Claude Managed Agents (beta, header `managed-agents-2026-04-01`), creating a session with the `async_tools` field makes the API check async tool support in these places:

- The agent's model, as it stands after any configuration overrides are applied.
- The model of every predefined agent that the agent lists, including one that the session never starts.

The advisor's model is not checked. So the preflight should apply the overrides first, go through each listed agent (even the rarely used florist helper), and skip the advisor. The error message names the unsupported model. Replace it with one that supports async tools, or omit `async_tools`.